A laundromat owner's nephew has offered to write a small Python program that turns machine-repair notes into plain notices for customers. His laptop is already cluttered with packages from old coursework, and he wants this job kept in a folder of its own.

The library he needs is the Anthropic Python SDK, which lets a Python program call the Claude API. Its package name is `anthropic`. The Claude Platform quickstart installs it inside an isolated project:

```bash
mkdir claude-quickstart && cd claude-quickstart
python3 -m venv .venv && source .venv/bin/activate
pip install anthropic
```

The first line makes the project directory and moves into it. The second creates a virtual environment named `.venv`, which holds this project's packages apart from the rest, and activates it. The third installs the SDK. He also needs a Claude Console account and a credential: either a sign-in through the `ant` CLI or an API key.